**I ran `/usage-credits` as the 1M context error told me to, but my Claude Code session still has the standard context limit. What did I miss?**

Probably the restart. This applies when you explicitly selected a `[1m]` model, the 1M-token context variant, and the `Usage credits required for 1M context` message names `/usage-credits`. On Pro, Max, and Ultra, the command turns on metered billing for the 1M variant. On Team and Enterprise, it requests usage credits from your admin.

Once usage credits are on, restart Claude Code or start a new session, whichever the message tells you to do. Until you take that step, the session stays at the standard context limit.